Making a chart's query an approved one that Claude can reuse takes write access to the Data artifact and five steps in Claude Data. The user opens the query for editing, switches on "Certify query," enters any instructions for Claude under "Additional context," clicks "Test," and then clicks "Publish." Only once a check has finished does the query appear as certified. The result is a certified query, a beta feature that defaults to on for Team plans and off for Enterprise plans.